The three Opus 5 versions, Claude Opus 5.6, Claude Opus 5.5 and Claude Opus 5, can advise one another in any direction through the advisor tool, which is in beta on the Claude API. When one of them is the executor (the model carrying out the task), its remaining advisor choices are Claude Mythos and Claude Fable at versions 5.2, 5.1 and 5. Nothing else qualifies. An Opus 4.x, Sonnet or Haiku model named as advisor (the model consulted for guidance) forms an invalid pair, which returns a `400 invalid_request_error`.